**How the Claude Messages API checks a returned `compaction` block**

When a `compaction` block is sent back to the Claude Messages API, three of its fields are checked, and each failure gives HTTP status 400. If `tool_changes` is not what came back with the block, the code is `compaction_tool_changes_mismatch`. If `content` no longer matches the text recorded by the block's `signature`, the code is `compaction_content_mismatch`. A `signature` that fails verification produces `compaction_signature_invalid`.